A Priority Tier request on the Claude API is counted twice over: it pulls from the organization's Priority Tier capacity, meaning its committed input and output tokens per minute, and it also pulls from the regular rate limits. If servicing the request would exceed those rate limits, the API declines it. Priority Tier is part of the legacy service tiers feature and is open only to organizations whose commitment already exists.